**Q: A customer says our Claude-based agent keeps clicking in the wrong place. I don't know whether that's our resizing code or the model. What's the quickest way to find out?**

Anthropic points to the localization playground in its computer use reference implementation, started with:

```
uvicorn localize.server:app --reload --port 8001
```

You upload any image and ask the model to point at a target. The playground renders the predicted coordinates back on your image at both display and native resolution. Anthropic calls this the fastest way to diagnose whether a click miss is a resize bug, a coordinate-scaling bug, or a genuine model error. It describes the tool as especially useful in your situation, where a customer reports bad clicks and you want to reproduce the failure in isolation.